Host-side custom tools in Claude Managed Agents are not limited to HTTP APIs. A Linear GraphQL call is one use, and the same shape serves the `gh` CLI, local eval scripts, and anything else that needs host-side auth or binaries. In every case the agent emits `agent.custom_tool_use`, the orchestrator (your process reading the session's event stream) does the work on your machine when the call is allowed, and the output goes back as `user.custom_tool_result`.